**Setup's done and roles are granted. Anything else I owe the dev team before they start calling Anthropic-managed Claude on Google Cloud?**

One thing: the workspace ID. Everyone who calls Claude Models on Google Cloud (Anthropic managed) needs it. Click **Open Claude Console** on the Claude page in the Google Cloud console, find your workspace ID in the Claude Console, copy it, and pass it on to the developers.

Sending it yourself matters because of how the IAM roles work. Of the three predefined roles, only `roles/claude.admin` on the project can open the Claude Console. A developer who holds `roles/claude.user` can send messages and count tokens but can't open the Claude Console to look the ID up.